**Q: AWS KMS key is on, Anthropic's access is intact, still `cmek_key_disabled`. What's left?**

Two causes remain that are specific to AWS KMS. `cmek_key_disabled` is the 400 error that Claude's customer-managed encryption keys (CMEK) feature returns when your key management service refuses Anthropic's call. You have covered the first two causes, a disabled key and removed access, so continue in this order:

1. See whether the key policy lists workspaces but leaves out the one making the request.
2. See whether an IP condition blocks Anthropic's outbound IP addresses.

Running `aws kms get-key-policy --region <REGION> --key-id <KEY_ARN> --policy-name default` prints the key policy for review. After you fix the cause, two limits apply when access returns.